On the train, Kenji thinks of a follow-up to a discussion he began with Claude at his office computer. His workaround so far has been to email himself pasted chunks of the chat, and he wonders whether continuing on his phone requires a more expensive subscription.

It does not. The Claude apps come in web, desktop and mobile versions, and they are available on all plan types: Free, Pro, Max, Ultra, Team and Enterprise. Conversations, projects, memory and preferences sync across all devices when the user is signed in. Kenji only needs to be signed in on both his computer and the Claude mobile app. The conversation from his desk is then there on his phone, along with his projects, memory and preferences, and the self-addressed emails become unnecessary.